Where should failure handling go when Claude's reply is streamed through an Anthropic SDK? It belongs around the code that reads the stream, such as a Python SDK loop over `stream.text_stream`. If the Messages API reports an error partway through, the SDK terminates the stream and the reading code gets an error in place of an event. A branch that checks incoming events for the type `error` would not run, since the SDK doesn't pass the `error` event on to application code.